**If I raise effort enough, Claude has to think, right?**

*I've been rewriting my system prompt for days to get more reasoning. A teammate says to set effort to `max`, which supposedly forces thinking every time.*

Your teammate is half right. With adaptive thinking on the Claude API, where Claude decides for each request whether to reason, effort is the main control, and you should set it before you work on prompt wording. Each effort level changes how often Claude thinks and how deeply. However, no level guarantees a thinking block, and that includes `max`, so a response can still arrive without one. Choose the effort level first, then add guidance in the prompt only if Claude still thinks too little or too much at that level.